# List Bundle Domains in the Claude API

List Bundle Domains is a beta endpoint among the organization endpoints of the Claude API, in the group that serves Claude Tag. It answers one question about a Claude Tag Bundle: which hosts does this Bundle allow, and which does it block? The entries it returns are called Bundle Domains, and they come back sorted by `created_at`, with the most recently created entry first.

The request is a `GET` to `https://api.anthropic.com` on this path:

```
GET /v1/organizations/claude_tag/bundles/{bundle_id}/domains
```

The single path parameter, `bundle_id`, is a string that identifies the Bundle. Bundle identifiers begin with the prefix `capp_`, as in `capp_011CZkZjLP1cWxj5EtMmdgbq`.

A successful response is a JSON object with two top-level fields:

- `data` is an array of `BetaClaudeTagBundleDomain` objects. It holds the Bundle Domains on the current page, newest first.
- `next_page` is either a string or null. It carries the cursor for the following page of results.

The documented example response shows what one element of `data` looks like. It has eight fields: `id`, `action`, `bundle_id`, `created_at`, `match`, `read_only`, `type` and `updated_at`. The example's `id` is `apr_01SvpyRQK3nN6eH9uhRA7n1q`, and its `type` is the string `"bundle_domain"`. Two identifiers therefore appear on the same object: `id` names the Bundle Domain itself, while `bundle_id` holds the `capp_` value of the Bundle.